Write access to a GitHub repository in a Claude Tag Bundle already covers reading, so a writable repository doesn't need a second entry for read access. It can't have one either, because a Bundle's two lists aren't allowed to overlap. In the Claude Tag API (beta, limited to Claude Enterprise organizations), a repository that Claude should modify belongs in `repositories`, and one that Claude should only read belongs in `read_only_repositories`.